**Worked Example: One Objective in Adspirer Search Ads**

Adspirer Search Ads is a paid search agent for Google Ads and Microsoft Advertising, offered as a plugin on the Claude marketplace. This example follows the sample objective from its listing, "more demos under a $50 cost-per-lead," through the work that the listing describes.

**Stating the goal.** A marketer gives the objective in conversation, which takes the place of a dashboard. According to the listing, Adspirer turns it into well-structured search campaigns.

**Before anything runs.** The new campaigns start paused. The marketer sets the strategy and approves the moves, so by the listing's account nothing goes live without that person.

**Continuing work.** The listing says that Adspirer keeps working once a campaign has launched, and it names the following duties:

- On keywords, Adspirer handles keyword research and match types (the settings for how closely a search must fit a keyword). It harvests high-intent search terms and "prunes the negative keywords draining budget."
- On money, it manages bids and bid strategies. It paces spend so that budgets land where the marketer wants them, and it moves money toward what is converting.
- On ads and measurement, it writes responsive search ad copy and refreshes it, and it audits conversion tracking.

**Returning to the marketer.** Anything that needs a human call is flagged by Adspirer, according to the listing.